**Version compatibility in scvi-tools: a textbook overview**

Anthropic's bio-research plugin, part of the knowledge-work-plugins repository, includes a troubleshooting guide for scvi-tools, a Python library whose models include scVI, scANVI and totalVI. One topic the guide covers is version compatibility, and the clearest example is how data gets registered before training.

In the 0.x releases, the setup step was a function in the `scvi.data` module. In the 1.x API, which the guide labels as current, the same step is a method on the model class:

```python
# 0.x API
scvi.data.setup_anndata(adata, ...)

# 1.x API (current)
scvi.model.SCVI.setup_anndata(adata, ...)
```

Here `adata` is the dataset being prepared, and the ellipsis stands for the remaining arguments. Which form a script should use depends on which release is installed, so the guide pairs this difference with a way to read the installed versions: import `scvi`, `scanpy as sc`, `anndata` and `torch`, and print the `__version__` attribute of each.

The printed numbers can then be compared with the guide's recommendations. As of late 2024, it recommended these minimums:

```
scvi-tools>=1.0.0
scanpy>=1.9.0
anndata>=0.9.0
torch>=2.0.0
```

The first line places an environment on the 1.x API, where `scvi.model.SCVI.setup_anndata` is the call to use. Because these recommendations carry the date late 2024, they describe what the guide advised at that time.